**Decision Guide: Does the Dext Connector for Claude Fit the Job?**

The Dext connector lets accounting and bookkeeping firms query their Dext practice data from Claude. Five questions help to settle whether it suits a particular task.

**1. Does the firm hold a Dext practice account?** The connector requires one. A firm that wants compliance information will find the statement "GDPR and ISO compliant" in the Claude marketplace listing, which points to trust.dext.com.

**2. Does the task change anything?** If it involves creating, editing or deleting a record, posting a journal or filing a return, the connector does not do it. The listing describes every tool as read-only, drawing on Dext and the firm's connected accounting software.

**3. Can the person asking already see the client in Dext?** Access follows existing Dext permissions. A practice or client that is hidden from a user in the Dext app stays hidden through the connector.

**4. Is the task UK tax preparation?** Four things are offered here: VAT return summaries broken down by tax code, Corporation Tax estimates for an accounting period, P11D requirement checks, and assets eligible for Annual Investment Allowance.

**5. Is ledger detail needed?** The connector covers invoices, aged payables and receivables, fixed assets, journals and wages journals. Live bank balances carry a condition: they are offered for clients connected to Xero, so the client's Xero connection is the thing to confirm when a balance is wanted.